A hundred-page insurance claim is routed to a frontier model, whereas straightforward triage is handled by lighter model tiers. The reasoning, as Anthropic's customer case study puts it, is that not every decision needs the same model. This tiered routing is how DXC Technology distributes work inside Assure, the Claude-based orchestration platform for its insurance portfolio.